**Q: My plan is one giant portfolio workbook with a tab for everything. Is that how the Claude Cookbook example does it, and how long does it take?**

The example goes the other way. In the Claude Cookbook's financial Skills notebook (Python, configured for `claude-sonnet-5-5`), the portfolio analysis workbook made with Anthropic's Excel skill, `xlsx`, is a focused file of 2 sheets: "Portfolio Overview" and "Sector Analysis & Risk". The notebook describes this as optimized for the Skills API and gives an expected generation time of 1-2 minutes.

Each sheet holds several labeled sections, so holdings and the portfolio summary share the first sheet, while sector allocation, risk metrics and rebalancing recommendations share the second. The notebook's testing found that 2-3 sheets per workbook works reliably, and it suggests multiple focused files for complex dashboards.